A developer at a tabletop-miniatures manufacturer builds an internal search portal on Anthropic's Compliance API. It indexes Activity Feed data alongside the chats, files and projects that staff create in claude.ai. The date filter uses a single "earliest available" value, and it keeps misleading people.

One value cannot work. The Compliance API follows its own retention model, separate from the legacy zero data retention (Legacy ZDR) and HIPAA arrangements, and the period depends on the type of data. The Activity Feed retains data for 6 years. Chat, file and project content from claude.ai lasts as long as the organization's retention policy says, unless a user deletes it earlier.

The portal needs a separate lower bound for each type. The developer finds the policy in claude.ai, under **Organization settings** on the **Data and privacy** page (https://claude.ai/admin-settings/data-privacy-controls).